**Q: Python Agent SDK: my `@tool` function is written. How do I get a prompt to use it?**

Wrap the tool in an in-process MCP server, put that server in `ClaudeAgentOptions`, and iterate over `query`. In the Python Claude Agent SDK, `mcp_servers` is a dict that registers the server under a name, and `allowed_tools` pre-approves the tool. Here `convert_units` is your function decorated with `@tool`:

```python
import asyncio
from claude_agent_sdk import query, ClaudeAgentOptions, ResultMessage, create_sdk_mcp_server

converter_server = create_sdk_mcp_server(
    name="converter",
    version="1.0.0",
    tools=[convert_units],
)

async def main():
    options = ClaudeAgentOptions(
        mcp_servers={"converter": converter_server},
        allowed_tools=["mcp__converter__convert_units"],
    )
    prompt = "Convert 100 kilometers to miles."
    async for message in query(prompt=prompt, options=options):
        if isinstance(message, ResultMessage) and message.subtype == "success":
            print(message.result)

asyncio.run(main())
```

`query` yields messages one at a time, so you consume it with `async for`.